An IT technician is preparing a colleague's laptop so it can run a demo next week. The demo is the road trip planner quickstart in Anthropic's claude-quickstarts repository, and he needs to know which tools must be installed and which commands create the resources the app depends on.

Provisioning takes two commands, in this order:

```bash
npm install
./agents/setup.sh
```

The setup script calls `ant apply` and passes it the `--yes` flag. That step has two prerequisites he should check first: the `ant` CLI must be version 2.0 or later, and `jq` must be installed. Once those are in place, `ant apply` creates the quickstart's Managed Agents resources and records their IDs in `claude-lock.json`.